Wasted credits and possible quality mismatches from one segment to the next are the two problems that the QuickDesign skill, in the claude-plugins-community repository, attributes to upscaling each video segment separately. To avoid them, the skill has Claude produce every segment at its native resolution first and join the segments into a single file next. Only that finished, concatenated video goes through `topaz-video-upscale`, the Topaz upscaler, and it does so a single time.